**I went through prompts, tools and attachments in my Claude API cost review. That's all input. What about the response side?**

Two checks cover the visible output when you profile costs from code. Find out how long the visible responses are, meaning the text the model returns to your application. Then find what `max_tokens` is set to in the code that builds each request.

If your application has several call sites, check each one, because a short classification call and a long report call may be configured differently or may share one value. Record response length and the `max_tokens` setting in the profile alongside your input findings, so output-token hygiene can be ranked against the other cost levers.